Where a model runs for Claude Managed Agents on Amazon Bedrock (beta) is decided by a prefix like `eu.`, `global.` or `us.` at the start of the Claude model's inference profile ID. In a US region, `us.anthropic.claude-sonnet-5-5` is one such ID. You pass it at agent creation in `model`, which the C# and Go SDKs capitalize as `Model`.